Three changes sit on the list of an engineer who maintains a warehouse inventory agent: give it a new capability, revise the inputs that an existing capability accepts, and upgrade a server tool to a later release. The agent's conversations are already in progress, and he does not want to lose the cached portion.

All three are covered by tool definitions in mid-conversation system messages, a Claude API beta dated September 22, 2026. Partway through a conversation, a developer can add a tool, change a tool's schema, or move a server tool to a newer version, and none of these invalidates the prompt cache. It works because a system message sent mid-conversation can hold a tool's full definition. He places the definition in a `tool_addition` block in such a message and includes the `inline-tools-2026-09-15` header.